**A subagent usage field that needs SDK v0.3.285**

TypeScript Agent SDK v0.3.285, the release that bundles Claude Code v2.1.285, is the minimum version for one of the fields inside a finished subagent's `usage` object. An app on an earlier SDK release needs to upgrade before relying on it. The field is optional and typed `unknown`, so TypeScript code has to narrow the value before using it. On the `Agent` tool's `AgentOutput` with `status: "completed"`, it is `usage.fallback_credit`.